**Microsoft 365 content that sensitivity label blocking skips**

Sensitivity label blocking keeps Claude from working with files and email that carry Microsoft Purview labels an organization has chosen; it is in beta for Enterprise plans. Several kinds of Microsoft 365 content are not checked at all: calendar events, Teams messages, meeting transcripts, and SharePoint pages and lists. One consequence is that a meeting invitation blocked as an email can still be read by Claude as a calendar event.